The document-critique template is one of the four templates included in the playground skill of Anthropic's Playground plugin. Its purpose is document review. It presents suggestions with an approve/reject/comment workflow. The plugin's playgrounds are self-contained HTML files that let a user work through controls, see a live preview, and copy out a prompt.